The developer of a voice assistant for warehouse pickers cares about response delay and cost. She ran Claude Sonnet 5.5 with `thinking: {"type": "between_tools"}` to avoid reasoning before each answer, and her first request after moving to Claude Sonnet 5.6 was rejected.

Thinking is always on for Claude Sonnet 5.6. The Claude API returns a 400 `invalid_request_error` saying that `"thinking.type.between_tools"` is not supported for this model, and the message continues by advising `"thinking.type.adaptive"` with `output_config.effort` set to `"low"`.

For the migration, she leaves out `thinking` and begins at `low` effort, which limits the cost and latency that thinking can add:

```json
{"output_config": {"effort": "low"}}
```

If the assistant must run with thinking off, `"between_tools"` remains available only on Claude Sonnet 5.5, at `high` effort or lower.